**Q: `text_editor_20250728` or `text_editor_20250124`? Do I just take the newer one?**

Pick by model, not by date. The text editor tool on the Claude API has model-keyed versions:

- `text_editor_20250728` is for Claude 4 and later models.
- `text_editor_20250124` is for earlier models.

If you target Claude 4 or later, the newer string is the right one. If your application calls both a Claude 4 model and an earlier model, set the `type` according to the model each request targets. Neither version needs a beta header. In both cases the text editor is a client tool, so Anthropic defines the schema and your application carries out the calls.